**MCP Inspector: which flags cover timeouts, output and shell completion?**

Those sit in the group of CLI-only flags that control how an invocation runs, so they need `mcp-inspector --cli`. The full group is `--connect-timeout`, `--format`, `-q` / `--quiet`, `--output`, `--output-format`, `--app-info`, `--advertise-apps`, `--strict`, `--verify`, `--require-digests` and `--completion <shell>`.

The completion flag accepts three values: `bash`, `zsh` or `fish`.

```bash
mcp-inspector --cli --completion zsh
mcp-inspector --cli --help
```

The second command prints the CLI's own help, because `--help` is forwarded to the client when a mode flag is present. The MCP Inspector's web and TUI clients don't define any of the flags in this group, since each client has its own flag set.